Before presenting at lab meeting, a stem cell biologist wants two columns in her table: the type assigned to each cell and a number showing how sure the model was about it.

Both come from the same method in scANVI label transfer as shown by the scvi-tools skill, which belongs to the bio-research plugin in Anthropic's knowledge-work-plugins repository. Here `scanvi_query` is the scANVI model created for her unannotated query data from a trained reference model. Calling `predict()` on it returns predicted cell types. Calling `predict(soft=True)` returns prediction probabilities instead, and the maximum for each cell, taken with `max(axis=1)`, serves as the prediction score.

```python
adata_query.obs["predicted_cell_type"] = scanvi_query.predict()

soft_predictions = scanvi_query.predict(soft=True)
adata_query.obs["prediction_score"] = soft_predictions.max(axis=1)
```

Her two columns end up in `adata_query.obs` as `predicted_cell_type` and `prediction_score`.